**Q: I came across something called Motley AI while browsing plugins for Claude. What does it actually do?**

Motley AI is a plugin listed in the Claude marketplace for working with business data. It lets users query that data through a semantic layer, which in Motley's case is a set of shared metric definitions, dimensions and table relationships placed over a connected business database. Besides answering questions, the plugin lets users build dashboards, reports and automations from live data. According to its marketplace listing, Motley reads only the data sources that an organization connects, and using the plugin requires a Motley account.